A regional internet provider's developer has written a prompt that describes in words how Claude should label support messages. Testing shows similar messages sometimes landing in different queues, and the team wants steadier results.

Few-shot prompting fits here. It means placing a few example requests in the prompt, each followed by the output expected. In a ticket classification prompt for the Claude API, the examples illustrate how the output should be formatted, which improves accuracy and consistency.

One example pairs a request with its one-sentence summary and intent label:

```
<request>Hello! I had high-speed fiber internet installed on Saturday and my installer, Kevin, was absolutely fantastic! Where can I send my positive review? Thanks for your help!</request>

<summary>The user seeks information in order to leave positive feedback.</summary>
<intent>Support, Feedback, Complaint</intent>
```

The developer adds several more pairs in this form after an `<examples>` tag, marking each one's input and output.